Some RBAC Groups in a Claude Enterprise organization cannot receive new members through the Claude API. These are the groups that an identity provider provisioned, and the API does not allow their membership to be modified. A script that calls the beta Add RBAC Group Member endpoint therefore has to leave those groups out. They can be recognized by their source type, which is `"scim"`.